# Questions and answers: Claude Code keys in dialogs and the transcript viewer

**Will pressing `Ctrl+C` twice in a dialog quit Claude Code?**
Usually not. In most dialogs a double press of `Ctrl+C` or `Ctrl+D` closes the dialog and leaves Claude Code running. Read the hint that appears after the first press, since it states whether the second press closes the dialog or exits.

**Can those two keys be assigned to something else?**
No. Both are reserved, so `~/.claude/keybindings.json`, the file for custom shortcuts, can't rebind them.

**How do I leave the transcript viewer?**
Use q, Ctrl+C or Escape. All three are defaults for `transcript:exit` in the `Transcript` context.

**What does Ctrl+E do in the transcript viewer?**
It runs `transcript:toggleShowAll`, which toggles showing all content. This applies only in the classic renderer. Under fullscreen rendering the viewer has no show-all toggle.

**Didn't Ctrl+E also do something on permission prompts?**
It did before v2.1.257. At that time `Ctrl+E` was the default key for `confirm:toggleExplanation`, an action that displayed a model-generated explanation of the command on Bash and PowerShell permission prompts.

**Which key switches fast mode inside the `/fast` dialog?**
Tab turns fast mode on or off there. The action behind it is `confirm:nextField`, and it belongs to the `Confirmation` context, the context for permission and confirmation dialogs. To use a different key, bind that action in a `Confirmation` block:

```json
{
  "bindings": [
    {
      "context": "Confirmation",
      "bindings": {
        "ctrl+f": "confirm:nextField"
      }
    }
  ]
}
```